**Can I treat `claude_chat_deleted` as a complete record of removed chats?**

*Our pipeline watches the Compliance API Activity Feed for that activity type and assumes any chat without one still exists.*

That assumption has a gap. When your organization's retention policy deletes a chat, the Activity Feed records no `claude_chat_deleted` activity, so the lack of that event doesn't show the chat is still there.

Retention removals surface when you read the chat: the request returns a 404 `not_found_error` with a message beginning `Chat conversation not found`. That message also covers a hard delete through the Compliance API and a chat in an organization your key can't read. Keep this gap in mind when tracing missing files or artifacts too, because their chat may have expired without a delete event.